A delivery manager is unsure whether to bolt an AI assistant onto her team's current process or rethink the process itself, and which tasks to hand over first. Anthropic's case study on Rakuten shows one company's choice. Rakuten did not retrofit existing processes with AI; it redesigned its development workflows around Claude Code's capabilities. Its engineers use Claude Code throughout the development lifecycle: writing unit tests, mocking APIs, building components, fixing bugs and generating documentation. Onboarding is covered as well. New team members at Rakuten use Claude to understand complex codebases and architectural decisions, which the case study says dramatically accelerates their ability to contribute meaningfully to projects.